**Wording of the Defensive coding and Abstractions rules for Claude**

Defensive coding and Abstractions close out Anthropic's sample prompt for reducing overengineering in Claude Opus 4.5 and Claude Opus 4.6. The first confines validation to system boundaries; the second sets the current task as the measure of complexity.

```text
- Defensive coding: Don't add error handling, fallbacks, or validation for scenarios
that can't happen. Trust internal code and framework guarantees. Only validate at system
boundaries (user input, external APIs).

- Abstractions: Don't create helpers, utilities, or abstractions for one-time
operations. Don't design for hypothetical future requirements. The right amount of
complexity is the minimum needed for the current task.
```